Airwallex, Pipe, Flutterwave and IG are named as users of the same set of AI agents for financial crime compliance. They apply the agents to verifying documentary evidence in real time, cutting false positives in anti-money laundering (AML) screening, and doing business due diligence. That claim comes from the listing for Parcha, whose agents serve fintechs and banks, in the Business intelligence category of "Powered by Claude", Anthropic's directory of businesses that use Claude.